**Q: Never streamed a tool call before. Could you walk me through what arrives, start to finish, when Claude searches the web in a streamed Messages API response?**

With streaming enabled, search events arrive as part of the stream. One search can play out in this sequence:

1. `message_start` opens the message.
2. A `text` block carries Claude's decision to search.
3. A `server_tool_use` block named `web_search` starts.
4. The search query streams in.
5. The stream pauses while the search runs.
6. A `web_search_tool_result` block delivers the results.
7. Claude's response follows, with citations.

Step 3 looks like this:

```sse
event: content_block_start
data: {"type": "content_block_start", "index": 1, "content_block": {"type": "server_tool_use", "id": "srvtoolu_xyz789", "name": "web_search"}}
```

The pause in step 5 is expected behavior of the web search tool.